**Aligning RNA and ATAC cells**

RNA and ATAC objects with mismatched cell counts need to be reduced to one shared set of cells in one shared order. The shared set comes from `common_cells = adata_rna.obs_names.intersection(adata_atac.obs_names)`, and each object is then indexed by it: `adata_rna[common_cells].copy()` and `adata_atac[common_cells].copy()`. In Anthropic's Bio-Research plugin, part of the anthropics/knowledge-work-plugins repository, the scvi-tools skill's troubleshooting guide gives this as the fix when the two modalities differ in size for the MultiVI model.